**Distributing plugin ZIP files to a Claude organization**

A plugin packaged as a valid .zip smaller than 200 MB can go to a Claude Team or Enterprise organization with no Git repository involved. The admin clicks "Add," picks "Upload a plugin," names the marketplace, supplies one file per plugin by dragging or selecting, and finishes with "Upload." The first time through, the destination "Upload to a new marketplace" is already chosen, while later uploads can target "Add to an existing marketplace." The result is called a manual marketplace.